Pulling the text out of a PDF page in Python can be done in two stages: first obtain a text page from the page object, then ask that text page for its text. Anthropic's PDF skill reference in anthropics/skills follows this pattern with the pypdfium2 library, where the first stage is `page.get_textpage()` and the second is `textpage.get_text_range()`. For the first page of a file it looks like this:

```python
import pypdfium2 as pdfium

pdf = pdfium.PdfDocument("document.pdf")
page = pdf[0]
textpage = page.get_textpage()
text = textpage.get_text_range()
```